Output, tool calls and session status are the three concerns of a TypeScript client reading a Claude Managed Agents (beta) stream. For output, it writes the `text` blocks found in `event.content` of `agent.message`. For its own tools, it reads the name, the input and the `evaluated_permission` that decides whether to run them, all on `agent.custom_tool_use`. Other tool calls arrive as `agent.tool_use` and `agent.mcp_tool_use`. Status comes through `session.status_idle` and `session.status_terminated`.

```typescript
case "agent.custom_tool_use":
  console.log(`Custom tool call: ${event.name}`);
  console.log(`Input: ${JSON.stringify(event.input)}`);
  break;
```

Each is a case under `switch (event.type)`.